Before he adds anything new for his team, an IT coordinator at a freight brokerage likes to see what comes in the package. The brokers live on the phone, and he wants the actual list of jobs an add-on can do for them.

The listing for the RingCentral plugin for Claude answers this under "What's included", where each skill is named with a description of its job. The skills listed include six. `call-followup-email` drafts a follow-up email from a recent call. `call-recap` recaps one recent call. `colleague-lookup` finds a colleague in the company directory and personal contacts. `communications-brief` produces a brief over a chosen time window. `fax-inbox` lists recent faxes. `manage-adaptive-cards` composes, posts, updates and deletes RingCentral Team Chat Adaptive Cards. He can check these six against what the brokers do each day.